**One thinking budget, several models, different outcomes**

A test harness sends the same fixed thinking budget to a range of Claude API models. The older models need it, since that is how they turn extended thinking on. Sonnet 4.6 and Opus 4.6 have it marked as deprecated. A 400 comes back from Sonnet 5+, Opus 4.7+ and Fable / Mythos 5/5.1/5.2, which have removed it, and from Claude Haiku 5.5, which offers adaptive thinking only. The parameter behind these differing results is `budget_tokens`.